**Code execution as a requirement for Claude skills**

Code execution is the environment that skills, Claude's packages of specialized knowledge and workflows, require in order to function. When it is disabled, the Skills section may not be visible or skills may appear greyed out. On Free, Pro, Max, and Ultra plans, enable it in Settings > Capabilities. On Team and Enterprise plans it is set in Organization settings > Plugins & skills in the "Policy" tab, so check with your organization's Owner. Once it is on, go to Customize > Skills.